Usage that halts partway through a billing period on sales-assisted Claude Enterprise comes back either when an owner lifts the cap higher or when the following billing period starts. These plans bill monthly in arrears and have no credit balance to run out. The mechanism behind such a stop is the spend limit, a maximum spending amount that usage is not allowed to pass.